Five seconds is all that a bus-route texting bot allows Claude, yet on slow days riders wait noticeably longer before the bot apologizes. The developer suspects that the limit is being ignored.

Retries explain the gap. The Anthropic Python SDK counts timeouts among the errors that it retries, so a request that times out is retried twice by default, for three attempts in all, with a wait between attempts.

The exception for a timeout is `APITimeoutError`, a subclass of `APIConnectionError`, and that is what the bot should handle to send its apology. If one attempt is all that riders can wait for, the developer can switch retries off with the `max_retries` option alongside the time limit:

```python
from anthropic import Anthropic

client = Anthropic(timeout=5.0, max_retries=0)
```